# Troubleshooting a Python MCP chatbot client

These entries apply to a chatbot that connects to a Model Context Protocol (MCP) server with the MCP Python SDK (2.4.0 or higher) and calls `claude-haiku-5-5` through Anthropic's Messages API, structured like MCP's Python client tutorial.

**The server connection is gone by the time a query arrives.** Check how the `Client` context was entered. The tutorial's client uses an `AsyncExitStack`, so the connection survives the return of `connect_to_server` and closes only when `cleanup` runs.

```python
self.exit_stack = AsyncExitStack()
self.client = await self.exit_stack.enter_async_context(Client(server_params, mode="auto"))
```

**It is unclear which protocol version is in use.** Read `self.client.protocol_version` after connecting. It holds the version that client and server agreed on, and the tutorial's client prints it at startup along with the tool names.

**An answer stops partway through.** Look at `stop_reason`, the response field that says why Claude stopped. The value `max_tokens` means the reply was cut off. For this model, `max_tokens` caps thinking plus the reply. The client should display the text it received, label it, and leave the loop without saving that reply to the history.

**The API rejects the conversation after a blank reply.** An empty assistant message is not accepted by the Messages API. When Claude finishes for a reason other than `tool_use`, `max_tokens` or `refusal`, store the reply only if it has content.

The last two fixes look like this inside the request loop, after `refusal` has been handled:

```python
final_text.extend(content.text for content in response.content if content.type == "text")

if response.stop_reason == "max_tokens":
    final_text.append("[Reply cut off at the max_tokens limit]")
    break
if response.stop_reason != "tool_use":
    if response.content:
        self.messages.append({"role": "assistant", "content": response.content})
    break
```